An operations associate knows her firm serves three unrelated families named Patel, and she wants to know what keeps meeting prep from picking up the wrong family's plan.

The `/pre-meeting` skill in Anthropic's Claude for Financial Advisors plugin settles identity inside the planning pull itself. According to the skill, the planning platform MoneyGuide stores households surname first and its search matches the start of the name, so the subagent doing the pull searches by surname.

Two results cover the cases where there is no clean match. The subagent returns `IDENTITY MISMATCH`, along with what it saw, when several households match or when the only match is a different household. It returns `NOTHING FOUND`, naming the surname it searched, when nothing matches at all. A search that turned up all three Patel households would therefore come back as `IDENTITY MISMATCH` with what it saw.